The pull request serves as the audit record when Claude is part of the PR review loop. The review policy in `REVIEW.md`, the file at the repo root that defines Claude's review passes, is applied to all PRs. Findings, fixes, ratings and approvals are each logged in the PR history.